TinyFish is a plugin listed in the Claude marketplace. Its listing calls it "The complete web toolkit for your agent" and names four capabilities. The plugin can search the web, with answers arriving in milliseconds according to the listing. It can fetch any URL and return the content as clean markdown. It can send a browser agent to navigate sites, fill forms and extract structured data. Finally, it can spin up a headless browser when full programmatic control is needed.